**How do I start Claude's built-in browser?**

*New here. I'm looking for a button that launches the browser in Claude Desktop. What do I press first?*

You start with a message. In Claude Desktop, describe what you want from the web, and the built-in browser opens for you beside the conversation. A request can be as plain as this:

> Compare delivery times on these three suppliers' sites and put them in a table.

Claude does the browsing, and the finished table shows up in your conversation. The built-in browser is available on Pro, Max, Ultra, Team, and Enterprise plans unless your organization's owner has turned it off, and Claude Desktop has to stay open and online while Claude browses.